**Troubleshooting: cost figures from a Claude model eval look wrong**

An eval runs each Claude model on the same set of cases. Its run cost is the total billed for all calls in one model's run. Three problems can distort the cost comparison that follows.

**Symptom: a model that makes mistakes looks cheaper than it should.**
Check whether the run cost was divided by calls. Wrong answers are billed like right ones, so they raise the price of every task the model does complete, and the divisor has to be completed tasks. In Claude Academy's August 2026 demo on 50 reports from the fictional consultancy Meridian, Claude Haiku 4.5 cost $0.0380 and completed 42 tasks. Dividing by 42 gives $0.0009, whereas dividing by 50 would understate it at about $0.0008. Claude Sonnet 5 ($0.0984, or $0.0020 per completed task) and Claude Opus 5 ($0.2323, or $0.0046) each completed all 50, so both divisors agree for them. Newer models will produce different numbers.

**Symptom: calculated costs seem too high or too low.**
Confirm that input tokens and output tokens were priced separately, since each has its own rate, and that both rates were treated as per million tokens. Then compare the rates with Claude's pricing page, which lists the ones in force today. Figures copied from an older table may be out of date.

**Symptom: the chosen model no longer seems to fit after an edit.**
An eval's verdict belongs to the prompt and the cases it was run with. Rewriting the prompt or swapping cases can change which model is right. Rerun the eval after either kind of change.